Dictation in Claude for M365 turns a user's speech into text, and the audio leaves the device to do so. With a Claude account sign-in, the add-in streams the audio while the user dictates. It passes through Anthropic's server at `pivot.claude.ai` on its way to Anthropic's transcription service, and the transcribed text returns to the add-in the same way.